When a team decides that its Java backend will run against Claude Platform on AWS, the existing Anthropic Java SDK dependency, `anthropic-java`, remains in the build. A second dependency joins it at the same version, for example `3.24.0` for both. Picking the right name matters, because `anthropic-java-bedrock` is a separate cloud artifact that is installed by the same method. The artifact that corresponds to Claude Platform on AWS is `anthropic-java-aws`.